A systems administrator at a university, Tomás, has been asked to roll out Claude inside Office for a department. He wants to know what pieces of the setup he has to produce and whether a tool covers them.

The Claude for Microsoft 365 Install plugin, found in the Claude marketplace, handles three parts of deploying the Claude Office add-in. First, it generates the customized add-in manifest. Second, it walks the administrator through Azure admin consent. Third, it writes per-user config, and it does so via Microsoft Graph extension attributes. These tasks are part of the plugin's wider purpose, which is provisioning direct cloud access for the add-in through Vertex AI, Bedrock, Azure AI Foundry, or an LLM gateway. Tomás can expect manifest, consent and per-user settings all to come from this one plugin.